**Zoom Scribe authentication**

Zoom Scribe authentication, as described in the Scribe runbook of the partner-built Zoom plugin for Claude, depends on having a Build-platform issuer credential pair available. From that pair the integration generates a JWT signed with `HS256`, and the token's expiry must be one hour or less. The secret stays on the server side. In the runbook's decision tree, a `401` response or other auth failure points to one of two causes: the wrong credential pair, or a JWT that has expired.